Who opens the connection to the server separates the two MCP options in Claude Managed Agents (beta). If Anthropic opens it, the Model Context Protocol server must offer an HTTP endpoint that Anthropic can reach, either directly or through an MCP tunnel. That option is the MCP connector. If your self-hosted worker opens it from within your network, nothing outside has to reach the server. That option is wrapping the server as custom tools, the fit for internal-only servers. Even then, the declared definitions, the input of each call and the posted results travel to Anthropic.